A solutions engineer at a hotel group has been asked by the loyalty team whether Claude can look at their marketing data. Before he answers, he wants the exact list of operations the connection exposes.

The team works in Adobe Journey Optimizer (AJO). The Adobe Journey Optimizer listing in the Claude marketplace names seven tools, served by an AJO MCP server that is in beta:

```
ajo_list_sandboxes
ajo_list_campaigns
ajo_get_campaign
ajo_list_journeys
ajo_get_journey
ajo_list_channel_configurations
ajo_get_loyalty_challenges
```

Four of the names use `list` and three use `get`, which fits the listing's statement that the plugin draws on AJO's retrieve APIs. Campaigns and journeys each have a pair of tools, one `list` and one `get`. Sandboxes and channel configurations each have a single `list` tool, and `ajo_get_loyalty_challenges` is the one whose name refers to loyalty. He sends the team the seven names along with the beta notice.